**From a `bot_notification` event to a structured reply in Zoom Team Chat**

Five steps take a Zoom Team Chat message from arrival to answer when a large language model (LLM) is involved. An integration first receives the `bot_notification` event, then extracts the user's text along with the channel context. Third, the LLM classifies the intent. Safe backend actions are executed fourth, and finally a structured response goes back to Team Chat. This sequence is the flow recommended in the LLM Integration example of the team-chat skill, which belongs to the partner-built Zoom plugin for Claude in anthropics/knowledge-work-plugins on GitHub.